**Q: I'm new to the Anthropic Python SDK. Can I say yes or no to a connector request from code, and do I do it by updating a status?**

You can, and each decision has its own method on the beta resource `client.beta.organization.connector_requests`, which has no `update` method. Approve with `approve(directory_connector_id)`, which sends POST /v1/organizations/connector_requests/{directory_connector_id}/approve. Deny with `deny(directory_connector_id, **params)`, which sends POST /v1/organizations/connector_requests/{directory_connector_id}/deny.

```python
# client is your Anthropic Python SDK client
approved = client.beta.organization.connector_requests.approve(
    directory_connector_id
)
```

The request is identified by `directory_connector_id` in both calls, and each returns a `BetaConnectorRequest`. Their signatures differ in one respect: `approve` takes only the ID, whereas `deny` also accepts extra params after it.